**`server_tool_use` versus `tool_use` with the advisor tool**

`server_tool_use` and `tool_use` are the two block types that an agent loop separates when it uses Claude's advisor tool (beta). A `server_tool_use` block named `advisor` in `response.content` means the executor model consulted the advisor model, and the loop records that in a flag. A `tool_use` block is a call to one of your tools, and only these get a `tool_result` from you.

```python
advisor_called = advisor_called or any(
    block.type == "server_tool_use" and block.name == "advisor"
    for block in response.content
)
```